**`config.add_span_processor` for console output (Anthropic Ruby SDK)**

`config.add_span_processor` is called inside the `OpenTelemetry::SDK.configure` block and attaches a span processor to the OpenTelemetry setup. Given a `SimpleSpanProcessor` that wraps a `ConsoleSpanExporter`, it causes each span from the Anthropic Ruby SDK to be printed to the console. A span is the OpenTelemetry record of one operation. Both classes sit in the `OpenTelemetry::SDK::Trace::Export` namespace. Run this block before the first Claude API call that should be traced.

```ruby
require "anthropic"
require "opentelemetry/sdk"

OpenTelemetry::SDK.configure do |config|
  config.add_span_processor(
    OpenTelemetry::SDK::Trace::Export::SimpleSpanProcessor.new(
      OpenTelemetry::SDK::Trace::Export::ConsoleSpanExporter.new
    )
  )
end
```